**Why the log shows `[Array]`, or no request contents at all**

An engineer building a real-estate listing writer needs to check what his server sends to Claude. He turns on debug logging in the Anthropic TypeScript SDK. Through pino he gets short lines of text with no headers or bodies. Without pino he sees the request, but the conversation reads `[Array]`.

Both results are expected, since the logger determines how much of a request is visible. Pino belongs to a group of loggers that print the message text and nothing more. The SDK's default logger, `globalThis.console`, does print headers and bodies, though Node.js and Bun abbreviate nested values, which is why `messages` collapses to `[Array]`.

To inspect headers and top-level body fields, he leaves out the `logger` option:

```typescript
const client = new Anthropic({
  logLevel: "debug"
});
```

Some bodies are never logged even then, such as file uploads and downloads.